What should count as "the user heard something"? A developer of a fleet-maintenance agent first checked only whether a response contained a `text` block, which missed progress notes and accepted empty blocks.

In a Claude API loop that reminds a quiet agent to speak, a step counts as spoken when it has a `text` block with non-empty `text` or a `thinking` block with non-empty `thinking`. Thinking blocks carry progress updates when `display` is `"updates"` (beta `thinking-display-updates-2026-08-18`); under `"omitted"` they are all empty and the count would be wrong. In Python:

```python
spoke = False
for block in response.content:
    match block.type:
        case "text" if block.text:
            spoke = True
        case "thinking" if block.thinking:
            spoke = True

if spoke:
    quiet_steps = reminders = 0
else:
    quiet_steps += 1
```

Speaking resets both counters, the quiet steps and the reminders sent, to 0. A silent step adds one to `quiet_steps`.